Whether a startup is eligible for AWS Activate credits is a question that one plugin in the Claude marketplace on claude.com is described as answering. The same plugin, by its listing's account, also finds startup offers that are usable by the person asking. Founders looking for it in the marketplace will see it under the name AWS Startup Advisor, a plugin that works inside a coding assistant.